**I run Claude Desktop on Linux and never get a login form when Claude browses. Should I just paste my password into the chat?**

No. Don't type your password into the chat. Sign in on the site yourself instead.

The secure sign-in form, which lets you enter login details for a site in Claude's built-in browser, needs Claude Desktop on macOS or Windows. The built-in browser itself comes with Claude Desktop for Linux (beta), but the form is limited to those two platforms. Even on macOS or Windows it may not appear, because it isn't available on every site or in every organization. The advice is the same in each of those cases: log in directly on the site.